A frontend developer named Ilya has built a folder of HTML and React boilerplate plus instructions for Claude, and he wants a single command that bundles it up, ideally into his project's `dist` folder.

The skill-creator guide in Anthropic's plugin-dev plugin (repository `anthropics/claude-plugins-official`) gives the command for packaging a skill, meaning a folder with a SKILL.md file and optional bundled resources. The first argument is the path to the skill folder:

```bash
scripts/package_skill.py <path/to/skill-folder>
```

An output directory is optional and goes in as a second argument. To send the package to `./dist`, Ilya runs:

```bash
scripts/package_skill.py <path/to/skill-folder> ./dist
```

Either form validates the skill automatically and, if validation passes, produces a distributable zip file.